Leaving out `leaf_index`, or sending a value such as `-1` or a non-integer, makes an inclusion proof request to the beta Access Transparency log invalid. The parameter identifies an event's position, so it has to be present and hold an integer of zero or more. When it does not, the Compliance API's `GET /v1/compliance/transparency_log/inclusion` endpoint responds with HTTP `400`.